**Migration note: replacing a cURL export with the Python SDK**

Our Claude Enterprise cost export pulls spend by claude.ai project and project tag (a key-and-value label on a project, such as `cost_code` = `CC-4410`) from the Usage and Cost Analytics API. This breakdown is in beta. The export is moving from a shell script to Python.

**What the shell script had to do.** cURL fetches one page per call. The script checked `has_more` in each response, and until it was `false`, it sent the identical request again with `page` set to that response's `next_page` value. Stopping early would have dropped rows.

**What replaces it.** The SDK requests every page on its own, as the `ant` CLI does, so the paging logic is deleted. One loop covers all of November 2026:

```python
client = anthropic.Anthropic()

rows = client.beta.organization.analytics.cost.list(
    starting_at="2026-11-01T00:00:00Z",
    ending_at="2026-12-01T00:00:00Z",
    group_by=["claude_project_id", "tags.claude_project[cost_code]"],
    limit=1000,
)

for row in rows:
    print(row.group.claude_project_id, row.cost.amount)
```

Whoever schedules the next month must update `starting_at` and `ending_at` together.

**What the new job needs.**

1. The latest version of the SDK. The same requirement would apply to the `ant` CLI had we chosen it.
2. The Analytics API key in the `ANTHROPIC_API_KEY` environment variable, where this code reads it. The key carries the `read:analytics` scope and comes from our primary owner, who turns on the Analytics API and creates it. A parent organization's key cannot report by project tag.
3. Access to project tags. The support article "Track spend by cost code with project tags" explains who has it, how tags are set up, and which products record a project.